Thirteen models accept a new system instruction in the middle of a conversation on the Claude API and on Claude Models on Google Cloud (Anthropic managed). By family, they are Claude Haiku 5.5; Claude Sonnet 5.5 and 5.6; Claude Opus 4.8, 5, 5.5 and 5.6; Claude Mythos 5, 5.1 and 5.2; and Claude Fable 5, 5.1 and 5.2. Each works with a `role: "system"` entry in the Messages API or a `system.message` event in Managed Agents. Both forms belong to the mid-conversation system messages feature.